**Q: What exactly is a "user profile" in the Claude API, and what do I do with one after creating it?**

A user profile is a record of an entity that your platform serves through the Claude API. The entity might be an end-user of your product, or a company that you resell Claude access to. Once the profile exists, you can attribute requests to that entity by sending the profile's `id` in the `anthropic-user-profile-id` header. Messages, Message Batches and token counting requests can all carry that header:

```
anthropic-user-profile-id: uprof_...
```

Replace `uprof_...` with the full `id` that `POST /v1/user_profiles` returned when you registered the customer.